"Server-to-Server OAuth With Webhooks" is a use-case guide inside the partner-built Zoom plugin, which lives in Anthropic's knowledge-work-plugins GitHub repository. Its title labels the pattern a common enterprise pattern. The guide says the pattern shows up constantly in high-frequency forum clusters and quotes three such questions: "Can I use Server-to-Server OAuth with webhooks?", "How do I validate webhook requests?" and "How do I automate meeting/user/report operations across the account?" The plugin itself is a Claude plugin for planning, building and debugging Zoom integrations.